An MCP (Model Context Protocol) tool may return structured data without any accompanying text. In that case the client from the Python "Build an MCP client" tutorial (MCP Python SDK 2.4.0 or higher) gives Claude the data as JSON inside a Messages API text block. Two conditions must both hold: the result carries structured data, and none of its `TextContent` blocks contains text. A result that already has non-empty text gets no added JSON block. The data is read from `result.structured_content`:

```python
{"type": "text", "text": json.dumps(result.structured_content)}
```